**Why a running session's geography can change**

A Claude Managed Agents session can have its model requests served from a different geography partway through, even though nobody edited its agent. This happens when the agent leaves `inference_geo`, the per-agent geography pin, unset. Every request from such an agent looks up the workspace's default at the moment it is served, so an update to that default reaches in-progress sessions. The workspace setting being consulted is `default_inference_geo`.